**How to find out why a Claude Managed Agents session went idle**

These steps apply to Claude Managed Agents (beta) after you receive a `session.status_idled` webhook. That webhook is sent each time a session goes idle, for any reason, so the cause has to be looked up in the session's events.

1. **List the session's events with a filter.** Filter on the event type `session.status_idle`. This is the event name, which lacks the final "d" of the webhook name `session.status_idled`. Sort in descending order and ask for one item, which gives you the latest idle event.

| Setting | Value | curl | CLI | C# and Go |
| --- | --- | --- | --- | --- |
| `types` | `session.status_idle` | `types[]` | `--type` | `Types` |
| `order` | `desc` | `order` | `--order` | `Order` |
| `limit` | `1` | `limit` | `--max-items` | `Limit` |

2. **Read `stop_reason.type`.** The value `requires_action` means the session is waiting on you.

3. **Read `stop_reason.event_ids`.** It names the events that the session is waiting on, so you know which ones to answer.

4. **Check your own sandbox if you host it.** With a self-hosted sandbox, an `agent.tool_use` event may be waiting for that sandbox to send back the tool's result. The copies of tool inputs and outputs held on your infrastructure are yours to keep or delete.

When you want to look through what the agent did in the session, open the session viewer in the Claude Console.